# Incident write-up: a missing dispatcher branch in a Claude calendar agent

**Setting.** A Python agent built on the Anthropic SDK calls `claude-opus-5-6` in a hand-written loop. Its dispatcher, `run_tool`, maps a tool name to code and ends with a guard for names it does not recognize:

```python
raise ValueError(f"Unknown tool: {name}")
```

**What happened.** A refactor deleted the `list_calendar_events` branch but left the tool in the `tools` array. Claude requested it in a `tool_use` block (the content block that carries a tool name, an `id` and the input), the guard raised, and the uncaught exception ended the program.

**What should have happened.** A failing tool is not a reason to stop a Claude agent. Whether the cause is an unknown name, a badly formed date or an oversized guest list, the error text belongs in a `tool_result` block flagged with `is_error: true`. With that information Claude can correct its input and try again, put a question to the user, or describe the limitation.

**Fix.** Each block now executes inside its own `try`, so one failure does not cost the other calls in the same response their results:

```python
tool_results = []
for block in response.content:
    if block.type == "tool_use":
        try:
            result = run_tool(block.name, block.input)
            tool_results.append({
                "type": "tool_result",
                "tool_use_id": block.id,
                "content": json.dumps(result),
            })
        except Exception as exc:
            tool_results.append({
                "type": "tool_result",
                "tool_use_id": block.id,
                "content": str(exc),
                "is_error": True,
            })

messages.append({"role": "assistant", "content": response.content})
messages.append({"role": "user", "content": tool_results})
```

The two result shapes differ only by `"is_error": True`, and Claude sees the flag together with the message. Good and bad results go into the same list and travel in one user message, which follows the assistant turn. The unknown-name guard needs no special treatment, because the `except` clause reports it like any other tool failure.